Marguerite designs the interface for a museum's remote-tour app on Windows. She is sketching an icon that shows whether speech is being turned into text during the tour, and she asks the developer how many versions of the icon to draw.

The answer is two. The app is built on the Zoom Video SDK for Windows, and the Windows API reference in the partner-built Zoom plugin for Claude (anthropics/knowledge-work-plugins) defines live transcription status like this:

```cpp
enum ZoomVideoSDKLiveTranscriptionStatus {
    ZoomVideoSDKLiveTranscription_Status_Stop,
    ZoomVideoSDKLiveTranscription_Status_Start
};
```

The enum `ZoomVideoSDKLiveTranscriptionStatus` lists only a stop value and a start value, with no paused or connecting entry. The developer has a spelling detail to watch. The type name runs `LiveTranscriptionStatus` together, while the values put underscores around `Status`, as in `ZoomVideoSDKLiveTranscription_Status_Start`.